About two-thirds of the requests by Curative's contracting agent Gwen to exceed its standard rate template are cleared by another agent, while non-standard cases reach CEO Fred Turner for his approval. The process begins with Gwen writing down why it wants the higher rate, after which the second agent judges whether that rate makes sense. Turner said this arrangement worked better for the health insurer than simply handing Gwen more authority. That second agent is Curative's rate reviewer, which runs on Claude Sonnet.